**After adding `fallbacks` to my `claude-fable-5-2` request, `response.content` sometimes has a block that isn't text. What is it?**

If its type is `"fallback"`, it marks a switch point. With the Claude API's beta server-side refusal fallbacks, where a policy-declined request is re-run on another model in the same call, you get one such block per model that ran and declined the turn. In the Python SDK, `block.from_.model` (note the trailing underscore) is the model that declined and `block.to.model` is the one that continued:

```python
for block in response.content:
    if block.type == "fallback":
        print(f"{block.from_.model} declined; {block.to.model} continued")
```

Sticky turns carry no fallback block, so the absence of one doesn't show that your requested model answered. To cover those turns, look for a `"fallback_message"` entry in `response.usage.iterations`.